**I run a weekly workshop and I'd love to have Claude set up the Padlet board for me. Can it build a new one from scratch and arrange the posts, or can it only edit existing boards?**

It can start from nothing. With the Padlet connector for Claude you can create new padlets (Padlet's collaborative boards) and structure them using sections, layouts, wallpapers, and appearance settings. Posts are covered as well: the connector adds, edits, arranges, pins, and sorts them. On boards that use the Freeform format, it can also draw connections between posts. That last feature is specific to Freeform boards.